The to-do list for a bike-share support bot has five separate lines: make a Google Cloud bucket, make an encryption key, define roles, grant Anthropic access, and prepare space for extra files. The developer expects a week of tickets.

One file covers all five. Enterprise Frontier Safeguards (EFS, in beta) offers customer-owned storage, which keeps a workspace's Sealed Safety Data in a bucket in your own cloud account. For Google Cloud Storage, the Claude Console provides a Terraform file named `customer-bucket-setup-gcs.tf`. Applying it creates the bucket, a Cloud KMS key of type `HSM` that encrypts the bucket, custom roles, and the grants to Anthropic's accounts. It also prepares the bucket to hold Transcripts and Safety Cases. Because the file creates the bucket, the developer supplies a new bucket name instead of building one beforehand.